The `anthropic-beta` header passes beta features through on Claude Platform on AWS, subject to some feature limitations. Amazon Bedrock offers only the beta features that it supports, and the way to request them depends on the endpoint. On `bedrock-mantle` they go through the `anthropic-beta` header. On `bedrock-runtime` they go through the `anthropic_beta` field of the InvokeModel request body.